To get a prototype running quickly, a startup founder named Olu drafts a workload sign-in rule that checks only who the token is meant for and accepts any subject. He asks whether that is enough.

It is not. In the Claude API, `BetaFederationRuleMatch` is the object that decides whether an incoming JWT (JSON Web Token) qualifies for a federation rule, and it must include at least one of `subject_prefix`, `claims`, or `condition`. Three shortcuts do not meet that requirement:

- `audience` alone is not sufficient.
- A wildcard-only `subject_prefix` like `*` does not count.
- An `iss` entry in `claims` that equals the issuer's own `issuer_url` is not sufficient either, because it narrows nothing.

Olu's draft relies on the first two. He can fix it with a `subject_prefix` that is more than a wildcard, a `condition`, or `claims` beyond that `iss` entry.